Sales reps at a furniture wholesaler often have two or three accounts added to Claude Duet for Mac, and they keep starting client research in the wrong one. Their IT lead, Kwame, has been reminding people to log out of the extras by hand.

The `disableMultiAccount` key replaces those reminders. Kwame deploys a configuration profile for Claude Duet's preference domain with this value:

```
Preference domain: com.anthropic.aibo.macOS
disableMultiAccount: true
```

Set to `true`, the key allows one account at a time and removes the other accounts from the Mac. Because of that removal, Kwame should warn the reps before rollout. The value counts only when the profile enforces it, and sign-in limits apply the next time the app opens. To control which organizations' users can sign in, the separate `forceLoginOrgUUID` key admits only users in the listed organizations.